No Claude Managed Agents session can start until there is an agent for it to point to. Work in the TypeScript SDK therefore begins with `client.beta.agents.create()`, whose result supplies `agent.id` and `agent.version`. A developer who wants to name the version along with the ID writes `{ type: "agent", id: agent.id, version: agent.version }`, and one who needs only the ID writes `agent.id`. Whichever is chosen becomes the value of the session's `agent` field in `client.beta.sessions.create`.